A workspace administrator at a marketing firm turned a Claude model off for the whole company. A week later a copywriter mentions using that same model in Chat, and the administrator suspects that the change was never saved.

He can confirm the change in the Compliance API: GET `/v1/compliance/organizations/{organization_id}/settings` returns `model_access`, the organization-wide access setting for each model that is publicly available without separate approval. An entry with `enabled` false shows that the model is off for the organization.

That setting does not fully determine what a member can use. Access also depends on the member's custom roles, on offers the organization redeemed, and on efficient mode and the model router in unified Chat and Cowork. Members who have the model router turned on can use some models in Chat and Cowork at any effort level, even if `model_access` turns those models off or limits their effort. Other products and features can have similar exceptions.